**Installing a root-owned `claude` binary on a runner VM**

A Claude Code self-hosted runner VM that works with the public beta Agent Proxy gets its `/usr/local/bin/claude` from the runner image's `RUN` commands, which leave the file owned by root. Before running them, find out which release to install. As root on the VM, fetch the latest release into a shell variable named `CLAUDE_CODE_VERSION`:

```bash
CLAUDE_CODE_VERSION=$(curl -fsSL https://downloads.claude.ai/claude-code-releases/latest)
```

The lookup and the install commands must share one shell. These example commands target x86-64 machines running Debian or Ubuntu.